**First time looking at CMEK here. For data that our key doesn't cover, like coworkers' profile pictures, does Anthropic shut those features off?**

They keep working. With customer-managed encryption keys (CMEK) on Claude Platform, features that store data under Anthropic's key stay available. You can turn off some of them, though not all, in **Settings**.

Account data for users in your organization belongs to this group: names, email addresses, and profile pictures are encrypted with Anthropic's key, not yours. Preserved records are in it too. Anthropic can preserve specific records in three narrow cases, and those records are encrypted with Anthropic's key.